Workspace-configured diff drivers and textconv no longer affect three of Claude Code's diff displays, because those displays work from raw git blob content as of release 2.1.222. The three are file-edit diffs in Claude Code on the web sessions, the workspace diff in Remote Control, and the `/diff` view.